**Leaving a run parked at the budget has a deadline**

A workflow run that sits paused at the session's budget cannot wait indefinitely. Its clock keeps moving during the pause, and it also moves while the run waits for your client. In the Claude Managed Agents beta, this clock is the run's lifetime limit, a value the agent can choose at the start of the run (one execution of its multi-agent program). Once the lifetime passes, the run ends with an `error` result whose error type is `timeout_error`.